**Our company runs Claude Desktop through a third-party provider. Can Claude look at our Outlook mail and SharePoint files, or do we have to build an integration ourselves?**

You don't need to build one. Claude Desktop v1.12603.1, released on 2026-06-11, added a built-in Microsoft 365 connector for third-party (3P) deployments. An administrator could configure it by choosing it from the server presets in the Setup window. Each user then signed in through their browser, and once connected, Claude could search and read four kinds of Microsoft 365 content: mail, calendar, OneDrive and SharePoint. The connector requested read-only access by default. If your installation predates v1.12603.1, update it to get the connector.